**Q: My Go code switches over stop reasons, and I wrote it back in June 2026. Someone mentioned a stop reason for the context window that I've never handled. What is it called, and when did it show up?**

It is `model_context_window_exceeded`. The Anthropic Go SDK (anthropic-sdk-go) added this stop reason in version 1.60.0, released 2026-07-23, so the SDK versions available in June 2026 didn't include it. A stop reason is the value that tells you why a response ended. Upgrade to 1.60.0 or later and add a case for `model_context_window_exceeded` to your switch, spelled exactly that way in lowercase with underscores.